**Repeated Enters no longer send a bug report**

Pressing Enter several times in a row could once send a report or open GitHub from Claude Code. Release 2.1.328 (November 19, 2026) stopped that by placing a Yes or No question ahead of the send. The command that gained this question was `/bug`.